**Choosing between a broad key and a narrow one**

You have two keys for the same third-party service: one with wide permissions and one limited to what a single job requires. For an agent on Claude Managed Agents (beta), store the limited one. Every action that the key permits is an action the agent can take, so surplus permissions enlarge the blast radius, meaning the extent of harm if the agent does something unexpected. The practice is called scoping the key minimally, and it applies to the key that you place in a credential inside a vault, the platform's credential store.